Which header goes in the config file? An engineer on an airline crew-rostering assistant running Claude Opus 5 sees two candidates for letting tools come and go during a chat, and her product ships on both the Claude API and Bedrock Mantle.

Both headers enable mid-conversation tool changes (beta), but they differ in how a `tool_addition` block specifies its tool. With `mid-conversation-tool-changes-2026-07-01`, the addition works by reference only: it names a tool already declared in `tools[]`. With `inline-tools-2026-09-15`, it works by reference or by value, where by value means the block carries the full definition.

Bedrock Mantle and Vertex have only `mid-conversation-tool-changes-2026-07-01`. For one code path across her deployments, she declares every tool up front and adds by reference:

```python
{"role": "system", "content": [
    {"type": "tool_addition", "tool": {"type": "tool_reference", "name": "swap_shift"}},
]}
```

Claude Sonnet 5 does not support the feature under either header.